# How Claude Code checks marketplace names

A marketplace in Claude Code is a catalog from which plugins are installed. Claude Code rejects two kinds of marketplace name: another spelling of a reserved name, and a name that impersonates an official Anthropic marketplace.

## Spellings of reserved names

A name need not be reserved itself to be refused. If Claude Code treats it as another spelling of a reserved name, adding it fails:

```text
Failed to add marketplace: "claude.code.plugins" is another spelling of "claude-code-plugins", a reserved marketplace name.
```

The refusal is worded differently when the name would need shell quoting: `This marketplace's name is another spelling of "<reserved>", a reserved marketplace name. It is not exactly the reserved name it appears to be.` In both cases, rename the marketplace to something that doesn't spell a reserved name and add it again.

## Impersonating names

`claude plugin marketplace add` rejects any impersonating name with `Marketplace name impersonates an official Anthropic/Claude marketplace`. The check is not limited to that moment. It runs every time Claude Code reads the marketplace's catalog, so a marketplace registered before the check blocked its name stops loading, and so do the plugins installed from it.

When the name imitates an official one, `claude plugin list` and the **Errors** tab in `/plugin` report each affected plugin with a message that begins like `Claude Code refuses the marketplace name "anthropic-plugins-v2"`. The marketplace itself reports `Claude Code refuses this marketplace's name: it looks like one of Anthropic's own`. Before v2.1.282, such plugins were reported only as failed to load, and the name was not identified as the cause.